Sunita, a platform engineer, updated Claude Desktop to pick up a fix for the component that runs on remote machines. Most hosts got it, but the one where a colleague keeps a recurring check running still behaves the old way.

In Claude Desktop SSH remote sessions, each host runs a remote server alongside the Claude Code engines. Claude Desktop replaces that remote server at a connection after an update that includes a new one, and the replacement ends idle engines on the host.

Claude Desktop 19.28495.1 or later puts the replacement off for up to 30 days while a session on the host has a `/loop`, a background task, or a scheduled job. A fix in the remote server therefore reaches such a host later, which explains what Sunita sees on the machine with the recurring check.